**Member questions about model pickers in Claude Enterprise**

*Why does my colleague see models that I don't?*
On the Claude Enterprise plan, admins use model access settings to control which Claude models are available, both for the organization and for individual custom roles. In every covered product, the model picker lists only the models you have access to, so two members on different custom roles can see different lists.

*I was added to a second group with a stricter custom role. Will I lose models?*
No. Access adds up across your roles: you can use any model that at least one of them grants, provided the organization has it enabled. Effort limits, which cap the computation used per response, work in your favor too. For each model you receive the highest cap that any of your roles allows, bounded by the organization's cap.

*Where did the higher effort levels go?*
The effort menu omits any level above the organization's cap or above your role-based cap for that model.

*A model is enabled for me. Why is it in one product and missing from another?*
Each product supports its own set of models. Being enabled makes a model appear only in the products that support it.

*Which products follow these settings?*
They are enforced in Claude Design, Claude Tag, Claude for Microsoft 365, Claude Cowork, Chat on web, desktop, and mobile, and Claude Code in the terminal, cloud sessions, and desktop (CLI version 2.1.199 or later). They are not yet supported in Claude Security or Claude in Chrome.